Kitchen remodels take months, so a home-renovation planner on Claude Mythos 5.1 shrinks long chats itself: it replaces the old turns with a summary and keeps the last few. Those kept turns then lose their reasoning. Claude Mythos 5.1 has preserved thinking, which matches each `thinking` block against the messages before it, and client-side compaction changes those messages.

On-demand compaction fits this case. It is a beta feature of the Claude API named `compact-2026-09-04`, and it is one of the server-side compaction and context-management shapes that the check honours. The check compares the conversation as the app sent it, so the API's own threshold compaction and context editing never count as edits either.

Without the beta, keep-tail or background compaction has no natural append-only form. The team would instead measure the loss and explicitly choose between `"error"` and `"drop_block"`.